On a platform team, Yusuf maintains a slash command that turns into a long deployment prompt for Claude Code. People sometimes type it during a release freeze, and his only safeguard is a warning in the team chat.

Claude Code has a hook event for this moment: `UserPromptExpansion`. A hook is a handler, such as a shell command or HTTP endpoint, that runs automatically at a given lifecycle point. This event fires when a user-typed command expands into a prompt, before that prompt reaches Claude, and a hook on it can block the expansion.

Yusuf registers a handler on `UserPromptExpansion` that inspects the JSON context Claude Code passes to it and checks whether a freeze is in effect. If so, the handler returns a decision that blocks the expansion, and the deployment prompt does not reach Claude.